**Q: Who actually sat down with the 129 people in Anthropic's report on checking Claude's work? Was it a research team on video calls?**

No human interviewer ran those conversations. For the Anthropic Education Report "How people check Claude's work", dated 2026-09-10, the interviews were conducted by Anthropic Interviewer, a qualitative interviewer that is itself powered by Claude. It used its standard consent flow with each participant. The people it spoke with were Claude Academy participants, and it asked them what discernment looks like when they work with Claude, meaning how they vet the accuracy and relevance of what Claude produces. Participants walked through recent pieces of work and explained how they had checked Claude's quality and accuracy.